**Q: Small Business plugin, content-strategy boutique example: what happens to the sales data before any recommendations?**

It gets summarized. In the retail boutique example for the content-strategy skill in Anthropic's Small Business plugin, an "Input data summary" comes ahead of the brief. It gives total revenue (USD 67,500 over 18 months in the sample), then ranks product categories by revenue and share of revenue: vintage leather jackets at USD 18,200 / 27%, 90s band tees at USD 12,400 / 18%, high-waisted denim at USD 9,800 / 14%, and the slowest seller, vintage hats, at USD 2,100 / 3%. Last come the trends: band tees growing 12% month-over-month for 3 months, and vintage accessories declining 8% month-over-month.